**Q: I run a small services firm and I'm thinking of putting a few of our people through a Claude certification. If they pass, what do they actually get, and what's in it for us?**

Each person who passes a Claude certification exam receives a digital badge. Anthropic's stated purpose for it is that "a services firm can show that its practitioners can design and deliver Claude solutions for clients." So the badge goes to the individual, and your firm can point to it as evidence of what its people can do with Claude. The exams behind the badge are proctored and identity-verified, delivered through Pearson Professional Assessments, and the certifications are available to Claude Partner Network members.